To avoid connecting twice to one Zoom RTMS media stream, a backend can check each started event against a table of streams it already holds, add the stream before connecting, and remove it when the stream stops. The partner-built Zoom plugin for Claude implements this in its RTMS lifecycle document with a Map keyed by `rtms_stream_id` and named `activeSessions`. The check on start ignores a repeat:

```javascript
if (activeSessions.has(streamId)) {
  console.log('Already connected to this stream, ignoring');
  return;
}
```

If the stream is new, it is stored with `activeSessions.set` ahead of the `connectToRTMS(payload)` call. Removal happens on stop:

```javascript
function handleRTMSStopped(payload) {
  const streamId = payload.rtms_stream_id;
  activeSessions.delete(streamId);
  // ... cleanup
}
```